**Origin labeling is done by application code**

Origin labeling means telling Claude where a piece of third-party text came from. In a Claude API application, your code does it, adding the statement to the tool result that passes the text on. A tool that returns mail, for example, can say that the text is the body of an email from an outside sender. The practice is useful with async tools, where outside text can resemble the result of a call that is still running. It lowers prompt injection risk but does not remove it.